The Message Batches API, the Claude API's asynchronous processor for Messages API requests, finishes most batches within 1 hour. Its maximum processing time is 24 hours. The first number describes the typical case and is not a promise for every batch, while the second is the upper limit. Code that waits for a batch to end should be prepared for the longer figure.